A travel itinerary app calls the Claude API from dozens of places in its Java code. The team wants response types checked upfront, but developers keep forgetting to append `.validate()` to new calls.

The Anthropic Java SDK offers response validation as a setting at two levels. Without it, a response that doesn't match the expected type throws `AnthropicInvalidDataException` only when the mismatched property is accessed. For one request, pass `RequestOptions` as the second argument:

```java
import com.anthropic.core.RequestOptions;
import com.anthropic.models.messages.Message;

Message message = client
    .messages()
    .create(params, RequestOptions.builder()
        .responseValidation(true)
        .build());
```

For this team, the client-level setting fits better, since it becomes the default for all method calls:

```java
import com.anthropic.client.AnthropicClient;
import com.anthropic.client.okhttp.AnthropicOkHttpClient;

AnthropicClient client = AnthropicOkHttpClient.builder()
    .fromEnv()
    .responseValidation(true)
    .build();
```

Both levels use the same `responseValidation(true)` builder call.